**Does scoping a vault credential to a host also let the sandbox connect to it?**

It does not. In Claude Managed Agents (beta), the `networking` list on an environment variable credential says where the real secret may be substituted, while the environment decides which hosts the sandbox can reach at all. The host needs to be allowed in both. For a cloud environment with `limited` networking, add it to `allowed_hosts`, as in this Python example:

```python
environment = client.beta.environments.create(
    name="inventory-agent",
    config={
        "type": "cloud",
        "networking": {
            "type": "limited",
            "allowed_hosts": ["api.example.com"],
        },
    },
)
```

Then list `api.example.com` on the credential as well.